On Monday, Hannah archived an old Claude Code cloud environment. On Tuesday she runs `claude --cloud` from her terminal and notices that the session started somewhere she never chose, without the variables she expected.

Months ago she had saved that old environment as her terminal default with `/remote-env`, the command that picks the default environment for cloud sessions created from the CLI. Once a saved environment is archived, CLI cloud sessions start in the fallback environment, and they keep doing so until a new one is picked.

Hannah runs the command again and selects a current environment from the picker:

```text
/remote-env
```

Her new choice is saved to `remote.defaultEnvironmentId` in her user settings. Next time, she can run `/remote-env` before archiving, so that her CLI sessions never land in the fallback.